If you add `{"type": "agent_toolset_20260401"}` to an agent's `tools` in the Claude Managed Agents beta and configure no permission policy, the pre-built toolset still has one. The response to creating the agent reveals it in a setting on the toolset entry:

```json
"default_config": {"permission_policy": {"type": "always_allow"}}
```

The policy that takes effect in that case is the toolset's default, named `always_allow`.